**Actor run tools in the Apify plugin**

`get-actor-run`, `get-actor-run-list`, `get-actor-run-log` and `abort-actor-run` are the Actor run tools in the Apify plugin for Claude. An Actor is Apify's term for a tool in its marketplace of web scraping, crawling, data extraction and web automation tools. Three of the four names begin with `get-` and one begins with `abort-`, and all four contain `actor-run`.